**`ZoomSDKBreakoutRoomsController` (Zoom macOS Meeting SDK)**

`ZoomSDKBreakoutRoomsController` is the breakout room controller in the Zoom macOS Meeting SDK, used from Objective-C. The Zoom plugin's breakout rooms reference obtains it by sending `getBreakoutRoomsController` to the meeting service and stores it as `boController`. It provides `requestJoinBreakoutRoom:` to join a room by ID, `requestLeaveBreakoutRoom` to leave, and `requestCloseAllBreakoutRooms` to close every room. Only the host can use that last method.

```objc
// Join breakout room
[boController requestJoinBreakoutRoom:@"room-id"];

// Leave breakout room
[boController requestLeaveBreakoutRoom];
```